**Why a sports-recap agent can't look things up on one platform**

Two teams at a sports publisher share an agent design that gathers scores online and drafts match recaps. One team uses the Claude API and the other uses Amazon Bedrock, where the lookup step is missing.

Platform availability explains the gap. Claude Managed Agents tools are in beta on the Claude API, Amazon Bedrock and Claude Platform on AWS, under the beta header `managed-agents-2026-04-01`. On Amazon Bedrock, however, the web fetch tool (`web_fetch`, which fetches content from a URL) and the web search tool (`web_search`) are not available.

For searching, the Bedrock team has another route: an agent can use AWS's Web Search Tool through Amazon Bedrock AgentCore Gateway. The recap agent on Bedrock should be designed around that tool rather than `web_search`.